**Our agent stalls every time it compacts. Is that unavoidable?**

*We built a long-running coding agent on the Claude API with on-demand compaction. It works, but when the history gets big, everything sits idle until the summary returns.*

The stall comes from the regular compaction loop, which sends the compaction request and waits for the response before taking another turn. Background compaction, often called async compaction, takes that request off the conversation's path. Your application starts the request and keeps sending turns on the full, unsummarized history while Claude writes the summary. Once the compaction block (the returned summary) arrives, you swap it in for the messages it covers, and turns added in the meantime stay after it. The feature is in beta on select models, behind the `compact-2026-09-04` header.